**Does my agent know about our repo's rules, or do I have to paste them into every prompt?**

*My Python Claude Agent SDK script runs in a repo with a CLAUDE.md and some skills. Must I copy all that into the prompt?*

No. The Claude Agent SDK can load CLAUDE.md, skills, and filesystem hooks from your project, and the agent then follows your project's conventions automatically. In Python, set `setting_sources` to `["project"]`, which loads those three from the current directory:

```python
from claude_agent_sdk import ClaudeAgentOptions

options = ClaudeAgentOptions(
    setting_sources=["project"],  # Load CLAUDE.md, skills, hooks from current directory
)
```

Pass that object as the `options` argument of `query()`. The TypeScript SDK names the same option `settingSources: ["project"]`.